**Why does `message_start` name a model I didn't request?**

*I sent `model="claude-opus-5-6"` with `fallbacks="default"`, and the very first stream event had a different model in it. Shouldn't it echo my request?*

Not necessarily. With server-side fallback, where the Claude API retries a refused request on another model inside the same call, `message_start` can name either the requested model or the fallback model. It already names the fallback model in two situations: when the refusal came before any output, or when sticky routing applies. So initialize your tracking from the event itself (`event.message.model` in the Python SDK) instead of from your request, and then update it from `to.model` at each `fallback` block.

The feature is in beta with header `server-side-fallback-2026-07-01`, on the Claude API and Claude Models on Google Cloud (Anthropic managed).